**Q: Are user profiles disposable? For a customer on ZDR that we still serve, I'd delete the old one and create a replacement afterward.**

That order is backwards. On Claude Platform, deleting a user profile removes its eligibility mark, the single mark that covers both Enterprise Frontier Safeguards (EFS) and zero data retention (ZDR). A customer who keeps ZDR therefore has to be moved to a new, approved user profile first, and only then should the old one be deleted.

Profiles also aren't meant to be swapped freely. As long as your platform serves the customer, their user profile shouldn't change. When a replacement is really needed, it must stay within the limit on changes.